**The rates section of the approval draft in Claude for Manufacturing**

"Commercial rates — internal, check these before you say yes" is the heading of a section in the approval draft that the Claude for Manufacturing `onboarding` skill puts before the user. It is the one place in the conversation where Claude is told to show commercial rates back, a single time, so that a typo can be caught. Nothing is written until the user says yes. After the write, rates are confirmed by name, not value.